Quick reply suggestions in an email client have to appear fast, and the team is testing Claude Fable 5.2 and Claude Sonnet 5.6 side by side. They pasted "answer directly, don't deliberate" into the prompt for both and planned to stop there.

Each model calls for a different order of steps, and both start with the `effort` setting, which guides thinking depth.

On Claude Fable 5.2, lower the effort level instead of prompting. In Anthropic's testing, an instruction to answer directly without deliberating didn't stop that model from thinking at `medium` effort and above.

On Claude Sonnet 5.6, try `low` effort first. If the team wants still less thinking, the next step is to add the prompt that was tested on that model. Anthropic's Prompting Claude Sonnet 5.6 guide covers reducing thinking.